**The thinking token estimate stopped updating. Has the response hung?**

*So I've got a little progress number driven by `estimated_tokens` from the Claude API, and every so often it just sits there. I'm tempted to cancel and retry whenever that happens. Good idea?*

A gap alone is no reason to cancel. The `estimated_tokens` values, which the `thinking-token-count-2026-05-13` beta header adds to `thinking_delta` stream events, don't follow a fixed schedule. They come at uneven intervals, so a quiet spell between two estimates isn't evidence of a stall.

Some events also carry `null` for the field, meaning that they include no estimate, and your number won't move on those. To judge whether the connection is alive, watch for events of any kind: while Claude thinks, the API sends events without text to keep the stream open.